An automation for a newsletter-drafting tool runs every command in a fresh shell. Its author set his variables once at the top, and later commands don't show the agent that lives on his local server.

The `ant` CLI finds a self-hosted Claude Managed Agents server through two environment variables, `ANTHROPIC_BASE_URL` and `ANTHROPIC_API_KEY`. Without them, `ant` calls the hosted service. In a shell that doesn't keep variables between commands, both must be set again in each `ant` command.

For the Docker Compose stack, run from the directory that holds `.env`, the key is the server API key, not the Claude API key:

```bash
ANTHROPIC_BASE_URL=http://127.0.0.1:8400 \
ANTHROPIC_API_KEY=$(grep '^CMA_SERVER__API_KEY=' .env | cut -d= -f2) \
ant beta:agents list
```